The sample inputs that Kenji typed for his travel-booking prompt all sound like Kenji. He is a product manager, and he wants test values that resemble what customers and internal systems would really send.

The Claude Cookbook recipe "Generate synthetic test data for your prompt template" has Claude plan before it writes any values. In this Python recipe, `claude-sonnet-5-5` writes a `<planning>` block with two parts. It first summarizes the prompt template and what its creator wants. It then goes through each variable, meaning each `{{placeholder}}` in the template, and describes who would supply it in production and what a realistic value looks like.

In the recipe's support-bot example, the plan says that a company or developer supplies `DOCUMENTS`, while a human customer casually types `QUESTION` into a chat widget or support form. Kenji can read the plan for his own template, edit it and pass it back.